Nothing is deleted at the start when you swap the credential that manages your Claude organization. You begin by making a second key with the usual creation steps for your organization type. In Claude Enterprise, for example, that means opening the API settings page in claude.ai, clicking **Create key**, naming the key and selecting its scopes, which can't be added later. A Claude Console organization uses its own creation steps instead. Creating this new key is the first of the three steps for replacing an Admin API key.